**Some of our tools inherit the toolset default and others override it. After the fact, how can I tell which policy decided a given call?**

Check the `evaluation` object on the tool-use event. Most tool-use events in Claude Managed Agents carry it alongside the top-level `evaluated_permission` outcome, and its `type` names the permission policy that produced that outcome, such as `always_allow`, `always_ask` or `auto`.

Under `auto`, where the server evaluates each call, the object holds more. It adds the server's determination as a nested `evaluated_permission` object, and for `ask` and `deny` outcomes it adds a `reason_code`:

```json
"evaluation": {
  "type": "auto",
  "evaluated_permission": { "type": "ask", "reason_code": "indeterminate" }
}
```

Most events have the object, but not all of them, so handle the case where `evaluation` is missing.